# Troubleshooting: MCP tunnel requests fail right after a CA was revoked

**Applies to:** Claude Enterprise MCP tunnels where you supplied the server certificate and are replacing the certificate authority (CA) that signed it.

**Symptom:** An Owner revoked the old CA under **Certificates**, and requests began failing straight away.

**Cause:** Requests fail immediately on any install that still uses a revoked CA. The failures continue until an Owner adds the CA again or you replace it. During a replacement, look for a cluster or host that was still serving the old certificate.

**Helm check:** After deploying the certificate from the new CA, each cluster needs a restart:

```bash
kubectl -n mcp-tunnel rollout restart deployment/mcp-tunnel
```

Let the rollout finish, then list the gateway pods and confirm that no old pod remains:

```bash
kubectl -n mcp-tunnel get pods -l app.kubernetes.io/component=gateway
```

**Docker Compose check:** Each host must satisfy one of two conditions. The first is a `TLS certificate reloaded` line, timed later than your copy of the new files, in this output, run from the deployment directory:

```bash
docker compose logs --since 1h mcp-proxy
```

The second is that you created the host's containers again after copying the files. A reload line from before the copy doesn't count.

**Prevention:** Hold the revocation request until every install serves the new certificate and a tool call through the tunnel succeeds. At that point, ask an Owner to revoke the CA that matches the old fingerprint.